Synthflow is a service for building and operating AI voice agents, which are agents that make and take phone calls. A Synthflow connector is listed in the Claude marketplace, where it carries the tagline "Build and manage AI voice agents from chat." The connector brings a user's Synthflow workspace into their AI assistant, and its listing offers an "Add to Claude" link.